**A migration-safe service layer for the Zoom Phone API**

Anthropic's knowledge-work-plugins repository on GitHub has a partner-built folder, and in it is the Zoom plugin, a Claude plugin for planning, building and debugging Zoom integrations. Its phone skill includes an example titled "Phone API Service Pattern (Migration-Safe)". The pattern has three goals: isolate OAuth token usage to server code, support the current call history/call element model, and keep compatibility with old payload fields while migrating.

The example's JavaScript function `getCallHistory(accessToken, from, to)` shows how these goals turn into code. It begins with the request:

```javascript
const qs = new URLSearchParams({ from, to }).toString();
const res = await fetch(`https://api.zoom.us/v2/phone/call_history?${qs}`, {
  headers: { Authorization: `Bearer ${accessToken}` },
});
if (!res.ok) throw new Error(`call_history failed: ${res.status}`);
```

The `from` and `to` arguments are encoded into a query string by `URLSearchParams`, and that string is appended to the `call_history` endpoint. The OAuth access token arrives as a parameter and is sent as a bearer token in the `Authorization` header. When `res.ok` is false, the function throws an error whose message carries the HTTP status. The pattern's other function, `getCallElement`, uses the same header and the same check, with the message `call_element failed: ${res.status}`.

Compatibility with older payloads is handled after the response is parsed into `data`. Under the comment "Normalize v2/v3 style for downstream code", the function picks its rows with the expression `data.call_history || data.call_logs || []`. It prefers `call_history`, uses `call_logs` as a fallback, and ends up with an empty array if neither field is there.